Four technicians at a regional internet provider have agreed to take turns a week at a time. Their supervisor, Osei, wants to see how the turns fall before committing to anything.

The PagerDuty REST API lets him test first. As the pagerduty-api skill in Anthropic's claude-tag-plugins repository lists it, `POST /schedules/preview` dry-runs a schedule definition and shows the rendered rotation without creating it. When the result looks right, `POST /schedules` creates the schedule. The body has `schedule`, shaped like this:

```json
{"type":"schedule","name":"<name>","time_zone":"<zone>","schedule_layers":[{"start":"<start>","rotation_virtual_start":"<virtual start>","rotation_turn_length_seconds":604800,"users":[{"user":{"id":"<id>","type":"user_reference"}}]}]}
```

Each layer holds `start`, `rotation_virtual_start`, `rotation_turn_length_seconds` and `users`. The value 604800 is one week in seconds, which matches Osei's plan. Each technician goes into `users` as a `user_reference` object.